An agency consultant is connecting a theater's ticket site to Mollie with the help of an AI agent. Most of her remaining work has little to do with charging anyone. She has to set up a webhook, confirm the organization's details and find reference material, and she wonders whether the agent's toolkit stops at payments.

It goes further, according to Mollie's plugin page in the Claude marketplace. The tool list of the Mollie MCP server also includes `CreateWebhook`, `GetOrganizationDetails` and `GetClientDocs`, next to its payment, subscription and settlement tools. The listing describes that server as turning the Mollie API into a toolkit for AI agents, covering account data as well as payments and subscriptions. It shows these three tools by name only. She can read the list at `https://claude.com/marketplace/plugins/mollie` and add the plugin there with "Add to Claude."